At a publishing house, the editorial team has asked for a Plugin that the company owns. Marta, the administrator, wants to record a choice for that one team now, and she expects to revise it or make a company-wide choice later.

The beta Set Plugin Installation Setting endpoint in the Claude API handles each of these cases. An installation setting states which members an organization-owned Plugin is for, and this request writes one:

```
POST /v1/organizations/plugins/{plugin_id}/installation_settings/{target}
```

The setting applies either to the whole organization or to one RBAC Group, so Marta can address the editors' RBAC Group alone. The same `POST` both sets a setting and changes one, so she needs no second endpoint when she revises her choice. She supplies `{plugin_id}` and `{target}` in the path each time.